Having zipped up her marketplace folder, a developer at a food-delivery company uploads it for a Claude Enterprise pre-import check. One plugin comes back as not found, although she can open its separate GitHub repository in her logged-in browser.

Her login plays no part in the check. Both validation endpoints of the Plugins API, `validate_archive` and `validate_repository`, read anonymously any plugin source that lives on GitHub outside the marketplace's repository. `validate_repository` reads the marketplace repository itself anonymously too. A private repository or a private plugin source is therefore reported as not found. Validation can also report that a GitHub sign-in is needed, using the code `marketplace_repo_sign_in_required`.

Uploading a `.zip` to `POST /v1/organizations/plugin_marketplaces/validate_archive` works around a private marketplace repository, but an outside private GitHub source is still fetched without credentials. Either endpoint needs an Enterprise Admin API key with `read:plugins` or `write:plugins`.